# Worked example: three routes around permission rules in Claude Code

Suppose an organization manages Claude Code in the terminal from the Enterprise Admin Console. It denies a directory with a `Read` deny rule and lists hosts under **Allowed egress hosts**, which runs Bash commands in a sandbox on macOS, Linux and WSL2.

**Route 1: the developer's sandbox settings.** The developer adds the directory to `sandbox.filesystem.allowRead` in their own settings. Sandboxed commands can now read it, and the same would hold had the denial come from `sandbox.filesystem.denyRead` or **Block reads outside working directories**. Claude's file tools still obey the `Read` deny rule and that block. The remedy goes in the computer's managed settings, because the console can't set it:

```json
{ "sandbox": { "filesystem": { "allowManagedReadPathsOnly": true } } }
```

This stops the override for `denyRead` and `Read` deny rules. An organization that uses **Block reads outside working directories** should not set it, because that block then doesn't reach sandboxed commands.

**Route 2: a mod.** A mod runs code as the developer, whether it arrives in an installed plugin, is loaded with `--plugin-dir`, or is written by Claude. Deny rules, **Disabled built-in tools** and **Built-in tool policy** don't govern the mod's own actions. This line in the organization's console JSON limits it:

```json
{ "allowManagedHooksOnly": true }
```

The cost is that developers' own hooks stop, along with hooks and mods in plugins that developers add, including plugins from the organization's **Plugin marketplaces**.

**Route 3: `claude mcp serve`.** The command gives another program access to Claude Code's tools, and that program's calls skip the permission rules. The **Allowed egress hosts** sandbox still applies. Only controls outside Claude Code limit this route.